# Review comments on a team guide to long Claude Desktop SSH sessions

The draft under review reads:

> Start your task in an SSH remote session and quit Claude Desktop. The Claude Code engine runs on the host, so the work always finishes. Reopen the session later to pick up where you left off.

**On "always finishes": check the host first.** Two kinds of host can lose a running turn, meaning Claude's work until it finishes responding. A Linux host with a time limit ends the engine at that limit. A host that ends a user's processes at logout takes down both the remote server and the engine when the SSH connection that started them closes. On Linux, look at systemd-logind: `KillUserProcesses` set to `yes` for the SSH user produces this behavior. Add a line telling readers to ask the host's administrator for an exemption, for example with `KillExcludeUsers`.

**On "quit Claude Desktop": not for every task.** Certain tool calls need Claude Desktop to answer, and they wait or fail while it is disconnected. For tasks that rely on those calls, the guide should say to keep the device awake and connected.

**On "pick up where you left off": describe both outcomes.** Unless the app refuses to start the session, reopening after a quit leads to one of two results:

- Claude Desktop rejoins the engine, and a turn in progress carries on.
- Claude Desktop can't rejoin, for example after some app updates or a managed configuration change. It then ends the engine and starts a new one from the transcript stored on the host. A completed turn shows in full, but a turn in progress is cut short.

Requesting changes on all three points.